While retiring an old automation account, a DevOps contractor named Lucía repoints a client's keyless Claude API login at a replacement service account. She pastes an ID from her notes, and the request fails with HTTP 400.

The keyless login is a federation rule, which mints OAuth access tokens for an external OIDC identity. The Claude API's beta Update Federation Rule endpoint checks what the body refers to: service accounts and workspaces must exist in your organization, and an invalid reference is rejected with a 400 error. Lucía's pasted ID came from a different client's organization. She finds the right ID and repeats `POST /v1/organizations/federation_rules/{federation_rule_id}` with an `org:admin` OAuth token, sending the complete `target` object because it is replaced whole:

```json
{"target": {"type": "service_account", "service_account_id": "svac_01SDCCSbTxrXDpWc1phhtcfK"}}
```

A `workspace_id` that names no workspace in the organization is refused the same way.